A birdwatching trip planner asks Claude to look up recent sightings online and open park pages. Its developer pasted in tool settings from another project, and now those requests come back as `400 Bad Request`.

The planner's Claude deployment in Microsoft Foundry is hosted on Azure, and the pasted settings name newer tool versions. With Azure hosting, web search has to be `web_search_20250305` and web fetch has to be `web_fetch_20250910`. These basic versions are the only ones supported there, and the rejection of anything later is intentional.

Switching to those two versions clears the error, at the cost of dynamic filtering, response inclusion, and cache bypass. If the planner depends on any of those three, the developer needs a deployment hosted on Anthropic: create one, then pass its deployment name in the `model` parameter.